**The context window includes thinking**

The context window of a Claude model is drawn on by thinking, the reasoning Claude does before it answers on the Claude API. Thinking counts against the window, so context budgets have to allow for it. Visible text is a poor guide to the amount: output tokens count the full thinking, while the response shows a summary or nothing at all. The share of output tokens that went to thinking is reported in the response's usage data:

```text
usage.output_tokens_details.thinking_tokens
```

Which thinking blocks from earlier turns are kept differs between Claude models.